**What Claude API ramp limits leave out**

Ramp limits, the Claude API's caps on how fast an organization's token usage on a model can grow, come with two exclusions in Anthropic's changelog announcement. Cache reads don't count toward ramp limits. The Message Batches API isn't subject to ramp limits at all. The first exclusion concerns a type of usage, while the second concerns an entire API.